**Someone told me a Claude support bot can have several system prompts, one for each kind of job. How would a query reach the right one?**

Through a separate intent classifier, a step that routes the customer's initial query. You build a decision tree that passes queries through the classifier and onward to specialized conversations, each with its own set of tools and system prompts.

Consider this design when your Claude support chatbot handles incredibly varied tasks. It has a cost: the method requires an additional call to Claude, and that call can increase latency. Before adding a layer like this, look at the lighter options of improving your prompts and adding tools to the prompt.